Two work orders whose hours per piece are identical down to the hundredth of an hour might look like evidence of a consistent, well-run week. The Claude for Manufacturing plugin reads that agreement differently, as a trigger for its backflush check on operation actuals. Claude is directed to apply the flag `probable_standard` and to present the reason for it. This rule is one of the edge cases in the plugin's `data-consolidate` skill, which joins plant data into one dataset.